Session threads have three events of their own in the Claude API's beta webhooks: creation, idling and termination. When a handler needs the data object for a newly created thread, the type is `BetaWebhookSessionThreadCreatedEventData`. A thread that has idled is represented by `BetaWebhookSessionThreadIdledEventData`, and one that has terminated by `BetaWebhookSessionThreadTerminatedEventData`. All three names share the prefix `BetaWebhookSessionThread`.